Ingrid maintains the standard Linux workstation image for a university computing lab. She keeps a fixed list of applications that handle URL schemes, and she noticed that Claude Code registers itself as the handler for links beginning with `claude-cli://`. She wants to keep that entry off the lab machines, although a colleague with a customized data directory wants it on his own laptop.

Those links are Claude Code's deep links. Version 2.1.83 (March 25, 2026) added the `disableDeepLinkRegistration` setting, which prevented registration of the `claude-cli://` protocol handler. Ingrid turns that setting on for the lab image.

The same release helped her colleague: on Linux, Claude Code began to respect `XDG_DATA_HOME` when registering the handler. He leaves `disableDeepLinkRegistration` off, and registration follows the `XDG_DATA_HOME` value that he has set.